A historian has hundreds of interview transcripts on his Mac and attaches them a few at a time whenever he asks Claude about a name or date.

Claude Duet for Mac can search and read files in folders that he adds in Settings > This Mac, even while the Mac is locked. It's designed to ask first unless "Always allow" is on. Adding a folder doesn't let Claude change the files in it, so this step grants searching and reading only.

Files Claude uses are processed on Anthropic's servers, and what it finds stays with the conversation even if he removes the folder later. On Team and Enterprise plans, the organization's computer use setting covers folders too.